At an architecture firm on Claude Enterprise, a developer is building two small tools: a dashboard that shows each designer's spending cap, and a bot that changes caps when a manager agrees. She needs to know which credentials to request and from whom.

Both tools call the Spend Limits API, whose endpoints require an Enterprise Admin API key. A key carries scopes, which are the permissions selected for it. `GET` endpoints need `read:spend_limits`, while `POST` and `DELETE` endpoints need `write:spend_limits`.

The dashboard only reads, so `read:spend_limits` is enough for it. The bot sets and clears limits with `POST` and `DELETE`, so its key needs `write:spend_limits`, plus the read scope if it also looks limits up. The organization's primary owner creates the key in claude.ai and selects its scopes, so her request goes to that person and names the scopes.